Looking through her analytics, a product analyst at a fitness coaching service sees visitors joining embedded Zoom sessions from the browser on their Samsung phones, at versions 20, 21 and 22. Those numbers look nothing like Chrome's, and she wants to know how old the underlying engine is.

Samsung Internet is Chromium-based but follows its own versioning scheme, as the browser support reference for the Zoom Meeting SDK for Web explains. That reference belongs to the Zoom plugin, a partner-built Claude plugin in anthropics/knowledge-work-plugins, and it gives this mapping:

| Samsung Internet | Chromium base |
|---|---|
| 20.0 | Chromium 106 |
| 21.0 | Chromium 111 |
| 22.0 | Chromium 118 |

She adds a column to her report translating each Samsung Internet release into its Chromium base, so that 21.0 reads as Chromium 111.